# Decision guide: which policy does your browser toolset need?

The Anthropic Python SDK's browser toolset (`browser_toolset_20260801`, used through `client.beta.messages`) takes two policies as options on your driver. The `url_policy` checks `navigate` addresses, and the `file_policy` checks `file_upload` calls.

**You want to limit where the model navigates.** Write a `url_policy(context, url)`, because the SDK ships none and `navigate` is unchecked without one. Return `None` to allow the address and raise `ToolError` from `anthropic.tools` to refuse it. This does not cover everything: `back`, `forward` and `reload` are not put to the policy, and it does not see redirects, subresources or navigations that a page starts. Add request interception in the driver and egress rules on the browser's container.

**The task needs no uploads.** Leave `file_upload` off, which is its default.

**The files sit on disk and you control the browser's container.** Use `BetaLocalFilePolicy`, imported from `anthropic.tools.browser`. It evaluates paths on the machine where the SDK runs, so each upload root needs the same mount path inside the container.

**The files are Files API documents.** List their IDs in `upload_document_ids`, which names the documents that the model may attach:

```py
from anthropic.tools.browser import BetaLocalFilePolicy

file_policy = BetaLocalFilePolicy(
    upload_roots=["/task/uploads"],
    upload_document_ids=["file_011CNha8iCJcU1wXNR6q4V8w"],
    download_dir="/task/downloads",
)
```

**The browser is hosted by a provider.** A hosted browser cannot mount your upload roots. Refuse path uploads and use `document_ids`, or check paths where the browser runs.

**The shipped file policy does not express your rules.** Write a custom one by implementing `BetaFilePolicy`, with `beta_check_upload_path(path, roots)` as its foundation.

Whichever file policy you choose, `file_upload` also requires a `confirm` callback before it can be enabled.